**Does a managed agent start with any tools?**

*Evaluating Claude Managed Agents. Would I need to supply every tool myself, and can I add our in-house ones?*

You don't have to supply everything. Claude Managed Agents provides a built-in toolset, and Claude uses it autonomously within a session.

Your in-house tools can be added as well. Managed Agents has its own way to add custom tools, so follow the Managed Agents approach rather than assuming that the Messages API procedure carries over. In the Messages API, you pass a tool with an `input_schema`, run the call when Claude returns a `tool_use` block, and send back a `tool_result`. The Tools page for Managed Agents covers both the built-in toolset and its method for custom tools.